Sequential, parallel, and evaluator-optimizer are the three agent workflow patterns that Anthropic describes in its March 5, 2026 article on the subject. Sequential workflows execute tasks in a fixed order. Parallel workflows run independent tasks across agents simultaneously. Evaluator-optimizer workflows handle outputs that need iterative refinement. Anthropic presents them as building blocks rather than rigid templates, noting that builders will often combine or nest them as requirements evolve.